A beekeeping co-op's developer filtered for round 1 to find harvest reports that passed on the first review. The filter missed those reports and picked up ones that had needed a second pass.

The counter starts at zero. With outcomes in Claude Managed Agents (beta), the agent works toward a rubric and a separate grader scores each iteration. The `span.outcome_evaluation_start` event includes `outcome_id` and a 0-indexed `iteration`, so the grader's first pass is iteration 0. An outcome satisfied on that pass ends with a `span.outcome_evaluation_end` event containing these fields, among others:

```json
{
  "type": "span.outcome_evaluation_end",
  "outcome_id": "outc_01a...",
  "result": "satisfied",
  "iteration": 0
}
```

The corrected filter matches `"iteration": 0` together with `"result": "satisfied"`. For labels that co-op members read, the app can add one to `iteration`.